`AnthropicReadOnlyAccess`, `AnthropicInferenceAccess`, and `AnthropicLimitedAccess` are AWS managed IAM policies for Claude Platform on AWS that all include the `Get*` and `List*` wildcards. A principal holding any one of the three can read every API resource, with the exception of those under Safety Cases. When that reach is too broad, replace the managed policy with a custom policy that lists only the actions the principal needs.